**Q: We're cutting a group of roles at once. Will the termination-review skill look past federal COBRA and the WARN Act to state rules too?**

Yes. The `termination-review` skill in the employment-legal plugin of Anthropic's claude-for-legal repository has Claude research any notices that the employee's jurisdiction requires at termination. Its examples are state unemployment notices, continuation-coverage notices beyond federal COBRA, and benefits continuation.

When the termination is part of a larger reduction, Claude also researches mass-layoff and plant-closing notices. That covers the federal WARN Act along with any state "mini-WARN" law or local ordinance that may apply. The skill notes that coverage thresholds and notice periods differ, and it requires primary-source citations that have been checked for currency.